Muting and stopping audio capture are two distinct controls in a React app that uses the Zoom Video SDK. A mute button reads `isAudioMuted` and calls `toggleMute`, with `setMute` also on offer. A start/stop button reads `isCapturingAudio` and calls `toggleCapture`, whose counterpart is `setCapture`. Both groups come from one hook, `useAudioState()` in `@zoom/videosdk-react`.

```tsx
const { isAudioMuted, isCapturingAudio, toggleMute, toggleCapture } = useAudioState();

<button onClick={toggleMute}>
  {isAudioMuted ? 'Unmute' : 'Mute'}
</button>

<button onClick={toggleCapture}>
  {isCapturingAudio ? 'Stop Audio' : 'Start Audio'}
</button>
```